The gap-surfacer skill in Anthropic's claude-for-legal regulatory-legal plugin explains why it demands confirmation before each Slack message. In its words, "Auto-send without confirmation is the most irreversible action in this plugin." The skill reasons that an automatic send would deliver content which the plugin's own footer says may be wrong to people who have no way to check it, and it concludes that this combination does not get to skip review.